**Q: What format should my MCP tools send their results back in so Claude can work with them?**

Claude reads whatever a tool puts in `content[].text`, so that text should be parseable. The tool-design reference of the `build-mcp-server` skill, from the `mcp-server-dev` plugin, gives four recommendations:

- Return structured data as JSON, using `JSON.stringify(result, null, 2)`.
- For mutations, meaning calls that change something, return a short confirmation such as `"Created issue #123"`.
- Include the IDs that Claude will need for follow-up calls.
- Truncate huge payloads and say that you did, as in `"Showing 10 of 847 results. Refine the query to narrow down."`

The confirmation in the second item also carries an identifier, `#123`, which serves the third.